Users of Hana's code editor plugin keep getting sent back to the login page when they work with one customer's Model Context Protocol (MCP) server. Her plugin already lists `refresh_token` in its `grant_types` client metadata, yet it never receives a token for renewing access.

MCP SEP-2207 (OIDC-Flavored Refresh Token Guidance, created 2026-02-04, Final) describes one possible cause. Some Authorization Servers, whether fully OpenID Connect (OIDC) compliant or simply adopting the convention, issue refresh tokens only when the `offline_access` scope is explicitly requested. The SEP allows that scope as an alternative signal so these deployments have a compatible path.

If the Authorization Server's metadata lists `offline_access` in `scopes_supported`, Hana's client MAY add it to the resource server's scopes before making the authorization request. Requesting it does not guarantee a refresh token. The current MCP specification overrides this historical SEP where they differ.